Redesigned Claude projects, launched in beta in Claude Code on September 17, 2026, have two kinds of parts: threads, which do the work, and a coordinator, which directs them. A user can monitor and guide progress in the main project chat, or go into an individual thread to examine and steer its details. Anthropic suggests briefing Claude in the project the way one would brief a chief of staff, and Claude then routes the work to new or pre-existing threads.